**Q: Where does shared state live in the Claude Cookbook latency multi-agent code? I want to know what to inspect when debugging a run.**

Look at the `Hub` object. In the Python recipe "Multi-agent teams under latency pressure and budgets", a `Hub` holds the shared state of one run: an inbox and an `asyncio.Event` for each agent, each agent's status, per-agent counts of task-tool calls in `usage`, and the run's `log`.

```python
def __init__(self):
    self.inbox: dict[str, list[dict]] = defaultdict(list)
    self.event: dict[str, asyncio.Event] = defaultdict(asyncio.Event)
    self.status: dict[str, str] = {}
    self.usage: dict[str, Counter] = defaultdict(Counter)
    self.log: list[dict] = []
    self._ids = itertools.count(1)

def new_helper_name(self) -> str:
    return self.register(f"helper{next(self._ids)}")
```

Helpers are named in sequence by `new_helper_name`, so they appear as `helper1`, `helper2` and so on.